**An empty builder for the always-allow policy in Java**

Some beta Managed Agents classes had a single required field, a `type` with one possible value. Claude Java SDK v3, for API version `2026-10-21`, fills that field in automatically, which leaves the caller nothing to pass. You construct these objects by calling the builder and building at once, as with the always-allow policy:

```java
BetaManagedAgentsAlwaysAllowPolicy.builder().build()
```

That form stands in for two things v3 removes: the class's `of(type)` factory method, and the enum-taking overload on its unions, such as `ofAlwaysAllow(type)`.